Rafael maintains a small internal web service that logs what his team's coding agent does. His workaround is a shell script that reads each event from stdin, wraps it in a `curl` call, and prints the reply. He would rather drop the script.

Claude Code can make that request itself with an HTTP hook. Hooks are handlers that Claude Code runs automatically at points in a session, and one with `"type": "http"` posts the hook's JSON input as the request body, with `Content-Type: application/json`, to the address in its required `url` field.

```json
{
  "type": "http",
  "url": "https://hooks.example.com/pre-tool-use"
}
```

His service replies in the same JSON output format that command hooks (hooks that run a shell command) use. Error handling for HTTP hooks differs from that of command hooks, so Rafael shouldn't assume failures behave as they did with his script.